Anthropic Sandbox Runtime (`srt`) governs write access with an allow-only pattern. Writes are denied everywhere by default, so paths such as `.` or `/tmp` have to be allowed explicitly, and an empty allow list means no write access. Where the two write settings overlap, `denyWrite` takes precedence over `allowWrite`. Reads have the opposite precedence, with `allowRead` ranking above `denyRead`.